`imchat:read:admin` and `imchat:write` are two Zoom classic OAuth scopes, meaning app permissions that each have associated APIs. The first is described as "View all users history and channels" and covers Get chat message reports and Get chat sessions reports. The second is described as "Send a team chat message to a Zoom Team Chat user or channel" and has one API, Send IM messages. Both are listed in `classic-scopes.md`, a reference in the Zoom plugin of anthropics/knowledge-work-plugins.